**Start event, then stop event, nothing between. Dropped packets?**

*In a Claude Messages API stream I saw a `redacted_thinking` block go from `content_block_start` directly to `content_block_stop`. Should I retry?*

That pattern is expected. A content block can have any number of `content_block_delta` events (the incremental updates), and some blocks arrive whole, with none at all:

- `redacted_thinking` blocks, unless the request asks for token estimates
- server tool results, such as `web_search_tool_result`
- the `fallback` block at each model boundary of a server-side fallback

An empty gap between start and stop for these block types isn't a sign of data loss. Write your handler so that it accepts a block with zero deltas rather than waiting for one.